The same request body behaves two ways for a real-estate listing writer built on Claude Opus 4.6. One environment returns text at an ordinary pace, and the copy running on Claude Models on Google Cloud (Anthropic managed) returns `400`. Both send `speed: "fast"` together with the `fast-mode-2026-02-01` beta header.

Claude Opus 4.6 has no support for fast mode, the option that raises output tokens per second. With that beta header present, the request succeeds rather than erroring, but it runs at standard speed, and the response reveals this:

```json
"usage": {
  "input_tokens": 8,
  "output_tokens": 12,
  "speed": "standard"
}
```

On Claude Models on Google Cloud (Anthropic managed), the header does not help and the `400` error comes back. Getting faster output requires a supported model, such as Claude Opus 5.5, which has fast mode on both the Claude API and that platform.